Organization settings > Artifacts controls whether Claude artifacts can be shared outside the organization, through email invitations and through links. Anthropic's guidance for nonprofits on Team and Enterprise plans is to set this outside sharing to match the organization's human-review rule. That rule is the line in an AI use policy saying that a staff member reviews anything AI produces before it is sent externally, published, or used to make a decision about a person.